**Isn't `Anthropic::Models::message_param` just the hash type in RBS?**

*I've always avoided it in signatures for message objects.*

It used to describe the hash form of a message. In the Claude Ruby SDK v2 (API version `2026-10-21`), the alias means the union of the three role classes for user, assistant, and system messages, so it's now the right choice for those signatures. A value typed `Anthropic::MessageParam` in RBS has no `role` or `content`, so move such declarations to the alias:

```rbs
def log_message: (Anthropic::Models::message_param message) -> void
```

Beta messages use `Anthropic::Models::Beta::beta_message_param`.